**Listing a bundle's credentials, domains and targets: do I get a slice?**

*I'm building an inventory of a Claude Tag bundle with the Anthropic Go SDK, and I assumed each list call hands back a plain Go slice.*

They return a `*pagination.PageCursor[...]` instead. Under `client.Beta.Organization.ClaudeTag.Bundles` (beta), `Credentials.List`, `Domains.List` and `Targets.List` each take the context, a `bundleID` string and a params struct. They send GET to `/v1/organizations/claude_tag/bundles/{bundle_id}/credentials`, `/v1/organizations/claude_tag/bundles/{bundle_id}/domains` and `/v1/organizations/claude_tag/bundles/{bundle_id}/targets`. The element type follows the resource:

```text
Credentials.List  *pagination.PageCursor[anthropic.BetaClaudeTagBundleCredential]
Domains.List      *pagination.PageCursor[anthropic.BetaClaudeTagBundleDomain]
Targets.List      *pagination.PageCursor[anthropic.BetaClaudeTagBundleTargetUnion]
```

For example:

```go
// params is an anthropic.BetaOrganizationClaudeTagBundleTargetListParams
page, err := client.Beta.Organization.ClaudeTag.Bundles.Targets.List(ctx, bundleID, params)
```